# How to keep Claude Code out of `.env`

**1. Add deny rules.** Permission rules decide what Claude may run, read and fetch. Put them in `.claude/settings.json`:

```json
{
  "permissions": {
    "allow": ["Bash(pnpm tsc --noEmit)"],
    "ask": ["Bash(git push *)"],
    "deny": ["Read(./.env)", "Read(./.env.local)", "Read(./secrets/**)"]
  }
}
```

The `.env` rule goes under `deny` because `deny` rules hold in every permission mode, auto and `bypassPermissions` included.

**2. Test them.** Ask Claude to open `.env` with the `Read` tool. Claude Code blocks the call.

**3. Learn where the rules end.** A permission rule matches tool calls and doesn't read intent. Claude Code does apply the `Read` rule to some Bash commands, such as `cat .env`, but a script that opens the file isn't covered. Network rules have a similar edge: denying `WebFetch` for a domain does nothing about `curl` to that domain unless the sandbox is on.

**4. Turn on the sandbox.** Run `/sandbox` in a session. The sandbox is an OS-level limit on the filesystem and network access of Claude's shell commands. It works on macOS, Linux and WSL2, and it picks up your `Read` deny rules and `WebFetch(domain:...)` rules.

**5. Decide about retries.** By default, when the sandbox blocks a command, Claude can ask to run it again outside the sandbox, and that request goes through the normal permission flow. To remove the retry, turn on strict sandbox mode in the **Overrides** tab of `/sandbox`.

**6. Isolate further if needed.** The sandbox isn't a security boundary. If you need to limit what Claude Code itself can reach, run it in a container or virtual machine.